A hotel chain's network administrator runs a caching proxy that has served outdated pages before. Before the company rolls out a central Claude Code policy, she asks whether developers might receive an old copy from the proxy instead of the current rules.

Claude Code addresses this in the request itself. With server-managed settings, available on Claude for Teams and Claude for Enterprise, clients fetch configuration from Anthropic's servers at startup and poll hourly during active sessions. The settings fetch sends this header so that intermediate HTTP proxies don't serve a stale response:

```
Cache-Control: no-cache
```

The header concerns proxies between the client and the server, and it is separate from Claude Code's own local cache at `~/.claude/remote-settings.json`. Her remaining jobs are to allow access to `api.anthropic.com` and to set `HTTPS_PROXY` if the fetch needs the proxy.